**Q: Our tokens carry `iss` as `https://idp.example.com:8443`, and I left the port off when registering the issuer for the Claude API. Same host, so that's fine, right?**

It will fail. Workload Identity Federation requires the JWT's `iss` claim to equal the registered `issuer_url` byte for byte, and that includes the scheme, the port and any trailing slash. One differing character is enough for verification to fail, and the exchange returns a `401` `authentication_error` that reads only `Authentication failed`.

Print the claim from the token you sent and compare it with the registered value:

```bash
jq -rR 'split(".")[1] | gsub("-";"+") | gsub("_";"/") | @base64d | fromjson | .iss' <<< "$JWT"
```

Register `issuer_url` with exactly that string, port included.